**Admin details for a self-hosted environment**

A self-hosted environment's admin details in Claude Code on the web were improved in version 2.1.348, released December 15, 2026. They began pointing out two kinds of stalled session: those queued while no runner was connected, and those waiting to retry after a failed start.